**I've read prints for twenty years, and a general tolerance note applies to any feature without its own callout. I assume Claude for Manufacturing's no-inference rule still allows that?**

It does. In the `customer-inquiry-intake` skill of Anthropic's Claude for Manufacturing plugin, a stated general tolerance is not an inference. A note such as "Unspecified tolerances ±0.005 in" is printed on the drawing, so applying it to a feature with no callout counts as reading the drawing. The skill records that case as follows, with the note cited beside the feature:

```
reading_basis: general_note
```

What the skill never allows is the other case, where the drawing states no tolerance and one is taken from the feature type or from what is typical. The dividing line is whether the value is printed on the drawing.